`mcp__` is the prefix that opens the full name of a Claude Platform docs MCP server tool in Claude Code. The server name comes directly after the prefix. In the example below, the server is `claude-platform-docs` and the tool is `search_docs`:

```
mcp__claude-platform-docs__search_docs
```

Because the server name is embedded in the full name, the full name shows whether the server's name contains `claude-platform`, which is the test for belonging to the Claude Platform docs MCP server.